**A credential that still injects into bodies after an update**

Suppose a vault environment variable credential in Claude Managed Agents (beta) was created with no injection setting, so both headers and bodies were enabled. An update that sends only `header` leaves `body` as it was, because unsent fields do not change. Spelling out both fields avoids this: set `injection_location` to `{"header": true, "body": false}`. Even with that value in place, code in the sandbox remains able to use the key against any host that the credential permits.